A process that normally took days was completed in under two hours with Claude during a hands-on demonstration for executives, according to Olga Pirog. The activity covered a full business analysis workflow, starting at brainstorming and ending with a presentation, and Pirog said it expanded the leaders' vision of AI's potential across the business. This structured exercise was designed at IG Group and is described in Anthropic's case study.